When a contract with an outside design agency ends, a toy manufacturer's developer runs a script that takes the agency's network off those permitted to reach Claude Enterprise. The script reports success, and she wants to mark access as ended that second.

A saved write and an applied change are separate moments in the IP allowlist Admin API (beta). After `POST /v1/organizations/ip_allowlist` returns the new list, changes can take up to 15 minutes to reach traffic, and that includes removals. In Claude Enterprise, some connections take longer still, so the agency's requests may keep working for a while. The period after the write is also when mistakes show up. She watches the company's applications for 403 responses, and if one comes from an address that should have stayed, she reads the list again and sends it back in full with the missed address added.